**Claude Meetings on Team and Enterprise plans: a comparison**

Claude Meetings, the feature that adds Claude to Google Meet calls, entered beta on November 12, 2026, when Anthropic said it was rolling out on Claude Team and Enterprise plans. The two plans start from opposite defaults for two settings: Claude Meetings itself, and joining calls with outside guests.

| Setting | Team plan | Enterprise plan |
|---|---|---|
| Claude Meetings | On by default | An Owner turns it on |
| Joining calls with outside guests | On by default | An Owner turns it on |
| Owner's role | Can turn either setting off | Turns each setting on |

A Team Owner therefore starts with both settings active and decides whether to switch one or both off. An Enterprise Owner has to enable each one, and turning on Claude Meetings is a separate step from allowing calls with outside guests.

Two further rules are stated without any distinction between the plans. The first concerns Claude's behavior when outside guests attend: it still takes notes, but it doesn't reply in the call chat. The second concerns availability. For as long as the beta lasts, Claude Meetings isn't offered to some organizations, among them those that have customer-managed encryption keys (CMEK), zero data retention (ZDR), or a HIPAA-ready configuration.